**Sign in with Claude: stable enough for production?**

*Is the "sign in with Claude" flow generally available, or can it still change?*

It can still change. Signing in with Claude is a Beta Service, meaning prerelease software. Anthropic may alter its endpoints, its parameters and its behavior while the beta lasts, and it might not be suitable for production use. It is provided under your agreement with Anthropic, such as the Commercial Terms of Service, together with the Service Specific Terms. Anything that you build on it now, including the code that verifies ID token signatures, depends on behavior that is still in beta.